**Worked example: one workday with Claude Duet**

This hypothetical day follows a user of Claude Duet, Anthropic's proactive agent for work, using the features described at its December 10, 2026 release. The app runs on Claude Opus 5.5 by default.

**Before the user is online.** Claude Duet has its own computer and browser in the cloud, so it can keep working while she is away.

**Morning.** A short brief arrives, as it does every morning. It may cover priorities, overnight updates, and prep for the day's meetings. Today that means a proposal she is meant to read, who will be on her calls, and a recap of the latest discussions. It also flags a calendar conflict ahead of time, a meeting scheduled over a trip to the airport, and offers to make an adjustment.

**Midday.** As things come in, Claude Duet tells her what is urgent and what can wait. She replies in the one ongoing conversation she keeps with it, as she would with a teammate, and hands it an objective rather than a straightforward task.

**Afternoon.** She gives it a standing rule: it may post updates in one particular Slack channel without asking first. Higher-risk actions are treated differently. Claude Duet is still designed to ask for her approval before things like payments and deletions.

**End of day.** She opens the Tasks tab, where all active, saved, and past tasks sit in one place. It works as a to-do list shared between her and Claude, so she can see what is in progress and steer it. To talk the work over, she uses a channel, since channels are where discussion with Claude takes place.